A pottery teacher named Elena greets new subscribers with a series of emails that beehiiv sends without her involvement. One email mentions a class that has ended, and she wonders whether Claude could work on that sequence.

The beehiiv connector in the Claude marketplace links a beehiiv workspace to Claude, and its listing names automations among the things Claude has access to. Its tools, the named actions that the connector offers Claude, include these for automations:

```
add_automation_step
delete_automation_step
delete_automation_trigger
edit_automation_email_content
get_automation
get_automation_email_content
```

Going by the names, two retrieve something (an automation, or an automation email's content), one edits that email content, one adds a step, and two delete a step or a trigger. Elena's outdated email matches `get_automation_email_content` and `edit_automation_email_content`. She installs the connector through "Add to Claude" on its claude.com listing.